`cache_read_input_tokens > 0` on a second identical request is a good integration-test assertion for Claude prompt caching. Cache hits should be verified again whenever prompt-assembly code changes, not only at setup, and a standing check beats a one-time look. In the Python SDK, where `response` is the reply to the second identical request, the check is:

```python
assert response.usage.cache_read_input_tokens > 0
```

Monitoring the `usage` fields is the other standing option.